**Choosing an MCP library for a Claude connector that handles files**

Before a Claude connector can accept uploads from Claude, its MCP library must let a tool return an `input_required` result that carries `_meta` written by the developer. Uploads and downloads both need something further from the library version: support for the protocol revision that file transfers, built on an experimental MCP extension, depend on. The server keeps its current revisions and adds this one over Streamable HTTP. That revision is MCP revision 2026-07-28.